**How do I work out which external actions really happened around a pause? The session history on our self-hosted Claude Managed Agents server looks clean.**

Go to each tool's own records, because the history can be incomplete or misleading here:

- MCP calls and custom tool calls that were already sent can finish, even when the history marks them as interrupted.
- MCP tool listings can retry.
- Web searches and web fetches can run without showing up in the history at all.

Custom tools need one more action. Your own application can start a custom tool call even when the agent is `paused`, so stop the application as well.